**Audit checklist: finding async tools in Java, PHP, Ruby and Rust code**

Suppose several repositories call the Claude Messages API and you must confirm that each one implements async tools fully. The pattern has an application answer a slow tool call immediately with a `tool_result` marked as running, declare the wait tool, and send the outcome later. Look for three markers per repository.

**Java.** The client should read `AnthropicOkHttpClient.builder().fromEnv().maxRetries(10).build()`. The tools should include `ToolUnion.ofWaitTool20261101(WaitTool20261101.builder().maxWaitSeconds(600L).build())`. First results come from `ToolResultBlockParam.builder()` with `.status(ToolResultBlockParam.Status.RUNNING)`.

**PHP.** Retries are set by `new Client(requestOptions: ['maxRetries' => 10])`. Expect two classes in use, `Anthropic\Messages\WaitTool20261101` and `Anthropic\Messages\ToolResultBlockParam\Status`. The first appears as `WaitTool20261101::with(maxWaitSeconds: 600)`, the second as `status: Status::RUNNING` inside `ToolResultBlockParam::with(...)`.

**Ruby.** Search for plain strings here. The client is `Anthropic::Client.new(max_retries: 10)`, the tool is `{type: "wait_20261101", name: "wait", max_wait_seconds: 600}`, and the result has `status: "running"`.

**Rust.** The markers are `anthropic::ClientBuilder::from_env().max_retries(10).build()?`, `.add_tool(WaitTool20261101::new().max_wait_seconds(600))` and `call.result("...").status(ToolResultBlockParamStatus::Running)`. Flag any `error_result()` whose block also gets a status. The helper sets `is_error`, a field that cannot share a block with `status`.

How to read the findings: a running status with no wait tool in `tools` is incomplete, since the feature requires that declaration. A wait tool with no code that holds and answers its call is also incomplete, because the API keeps no connection open during a wait and measures no timeout. Missing retries leave the loop exposed to ending on a short overload while work is still running.